A developer who wants to read a summary of Claude's thinking needs the native Claude API, which can return summarized thinking. Calls made with an OpenAI SDK through Anthropic's compatibility layer come back without the thinking content. One OpenAI setting related to reasoning is also disregarded by that layer: the `reasoning_effort` request field, which is listed as ignored.